**Q: I've filtered my pending calls after a reconnect and four remain. What do I actually do with them?**

Compare them with your own record of the calls that you started. In Claude Managed Agents with async tools (beta, header `managed-agents-2026-04-01`), a recorded call is never started again. Send its result when you have it. If the work was lost, send an error result that says the outcome is unknown.

Then answer whatever is left. One case can mislead you: a custom tool call that you already allowed still shows `ask` as its `evaluated_permission`. Don't confirm it a second time. Run the tool and return a custom tool result with a `user.custom_tool_result` event.